**When old CA files can be deleted**

A session that works through the proxy is the signal to clean up after changing a certificate authority (CA) on a Claude Code self-hosted Agent Proxy. Until you have seen that, leave the previous files where they are. After it, the previous files should be deleted and the runners should no longer carry the previous CA. Holding on to the files during that interval is what gives a serving CA or interception CA replacement its way back.